When a new system is meant to behave differently from the old one, its written behavioral spec becomes the reference, and a spec is less objective than a running system to diff against. That brings in a larger share of model judgment and can make results more variable. Evidence comes from spec-derived tests, independent adversarial reviews by Claude against the spec, and differential checks wherever old behavior survives. Gaps in the spec surface first in the certificate, the conditions each change must meet, so revisions are expected. Anthropic's "How to prepare for AI-driven code modernization projects" names this type "reimagine" and calls it the hardest case.